# How to Prepare a Household Read From a Custodian

These steps follow the account-only systems rules in Anthropic's Claude for Financial Advisors plugin for Claude Cowork. They are the instructions Claude is given when a system, such as a custodian, keeps accounts and their owners but no households. The "read" is the request for the system's data, and its "dispatch" is the set of instructions sent with it.

1. **Search first.** Before the read goes out, look through the system's client and account-owner records using the household members' names.
2. **Show the whole result.** The advisor sees every account the search returned, including any whose owner's name doesn't match.
3. **Describe each account.** Give the owner's name, the masked account number, and the city and state that the system gives.
4. **Ask the advisor.** The question is which of these accounts belong to this household.
5. **Send the read with exactly the confirmed accounts.** The dispatch says that the advisor confirmed them. It also says that an account title that doesn't match the household's names is not a mismatch.
6. **Give the read a way to look each account up.** Where the system provides its own key for an account, that key goes in the dispatch. Otherwise the dispatch carries the full account number.

Masking applies at every point where a person reads the output. Anything shown to the advisor or written into a document displays each account number masked, and never in full.